**I got as far as customizing my Lock Screen and now I'm staring at it, not sure what to press. I figured Claude would go somewhere near the top. Where is it supposed to sit?**

Look at the bottom of the screen instead. The "Open Claude" shortcut, which opens Claude for iOS, goes in one of the two circular slots at the bottom of the Lock Screen. Either slot works. Click an empty area on whichever of the two you prefer, scroll to add "Open Claude," and then click "Done" in the top right corner.

This Lock Screen option for Claude for iOS is available on iOS 18 and above.